To pass several values for one parameter to the Claude Enterprise Analytics API, write the parameter again for each value. A developer who wants a report limited to two products, chat and Claude Code, builds this query string:

```
products[]=chat&products[]=claude_code
```

The name is repeated, and each repetition carries a single value. The trailing `[]` is part of the parameter name. This convention is called bracket notation, and the API uses it for its list parameters.